# Worked Example: Sorting Four Contracts with material-contract-schedule

Suppose diligence has covered four hypothetical contracts, and the purchase agreement's Material Contract definition includes a dollar threshold of $X and a change-of-control prong. A prong is one condition in that definition. The material-contract-schedule skill, from the corporate-legal plugin in Anthropic's claude-for-legal repository, would handle them as follows.

**Applying the definition.** In Step 2, every contract reviewed in diligence is entered in a table that shows the prongs it meets and whether it is included.

| Contract | Meets prong(s) | Include |
|---|---|---|
| Contract A | $X+ annual value; change-of-control provision | Yes |
| Contract B | none | No |

**Raising edge cases.** Contract C is worth just under $X but matters to the business. Contract D meets the dollar prong but is being terminated anyway. These are two of the three edge cases that the skill tells Claude to flag for human decision. The third is an oral agreement or side letter that may or may not count.

**Gathering data for Contract A.** According to the skill, a schedule entry typically needs eight fields. The contract supplies the counterparty name, title or type, date, and term or expiration. Annual or total value comes from the contract or from management data. The prong met comes from the Step 2 analysis, consent required for the deal comes from a diligence finding, and the VDR (virtual data room) reference comes from the diligence inventory.

**Handling a gap.** If the existing diligence extraction for Contract A lacks an expiration date, the skill's instruction is "flag it — don't guess."